**Getting Claude to answer from your own documents**

To have Claude answer from specific documents rather than only its general training knowledge, an application can follow a six-step sequence. It splits the text into chunks, turns every chunk into an embedding (a numerical vector), and saves those vectors in a vector database. Once a user asks something, the application embeds the question, searches for the closest stored vectors, and writes a prompt that holds both the question and the matching chunk. This sequence is known as a retrieval-augmented generation pipeline, or RAG pipeline.